**`EncryptAndDecryptThroughS3` has a single condition**

`EncryptAndDecryptThroughS3` allows `kms:GenerateDataKey` and `kms:Decrypt` on the bucket's KMS key for the verify, transcripts and review roles of Enterprise Frontier Safeguards (EFS). The review-only Amazon S3 Terraform file attaches just `kms:ViaService`, pointing at S3. It does not test `aws:SourceIdentity`, which the S3 statements of the transcripts and review policies do test.

```hcl
{
  Sid       = "EncryptAndDecryptThroughS3"
  Effect    = "Allow"
  Action    = ["kms:GenerateDataKey", "kms:Decrypt"]
  Resource  = aws_kms_key.retention.arn
  Condition = { StringEquals = { "kms:ViaService" = local.s3_via_service } }
},
```